Six Premium seats would come to $600 USD at $100 USD each, yet the monthly Claude API credit for such a team is $500 USD. That ceiling is the cap on the pooled balance of a Claude Team plan, which sums $100 USD per Premium seat and $20 USD per Standard seat. Identical per-seat rates apply on the discounted Nonprofit and Scientists Team plans.